**Q: Some of my images are local and some are links. Do I need two different LlamaIndex calls to Claude?**

Only the loading step changes. In the Claude Cookbook's "Multi-modal" notebook (March 8, 2024), local files are read with `SimpleDirectoryReader` and web images with `load_image_urls`. Either result goes to `AnthropicMultiModal.complete` through the same `image_documents` parameter:

```python
from llama_index.core import SimpleDirectoryReader
from llama_index.core.multi_modal_llms.generic_utils import load_image_urls
from llama_index.multi_modal_llms.anthropic import AnthropicMultiModal

anthropic_mm_llm = AnthropicMultiModal(max_tokens=300)

# Local file
image_documents = SimpleDirectoryReader(input_files=["prometheus_paper_card.png"]).load_data()
response = anthropic_mm_llm.complete(
    prompt="Describe the images as an alternative text",
    image_documents=image_documents,
)

# URLs, where image_urls is a list of image links
image_url_documents = load_image_urls(image_urls)
response = anthropic_mm_llm.complete(
    prompt="Describe the images as an alternative text",
    image_documents=image_url_documents,
)
```

That Python notebook reuses one `anthropic_mm_llm` object and an identical prompt for both requests.